**Q: What comes with the Chameleon Control plugin for Claude?**

Three components are included in Chameleon Control, the read-only Claude marketplace plugin for Chameleon customers in the European Union. The first is a connector that shares the plugin's name, Chameleon Control, and connects to ai.chameleon-smarthome.com. The second is a skill named `control`, which covers how to answer questions about Chameleon projects, buildings, apartments, controllers, heating zones and meters with that connector, and how to connect it. The third is the `/project-health` command, which produces a weekly health report for one Chameleon project. That makes one connector, one skill and one command.